**Is adopting a freshly released Claude model a big code change on Managed Agents? I'm bracing for edits to token limits and history handling.**

Those edits aren't needed. Claude Managed Agents (beta) manages `max_tokens`, `thinking` and the conversation history, so you leave them alone when the model changes.

What you change is `model` (`Model` in C# and Go) on the agent definition. In Python, where `agent` is the agent that you retrieved:

```python
updated_agent = client.beta.agents.update(
    agent.id,
    version=agent.version,
    model={"id": "claude-opus-5-6", "effort": "medium"},
)
```

The new model applies from the next session that you create, apart from certain cases that keep the old model. The update replaces the whole `model` value, so include any settings that you want to keep, such as `speed` or `inference_geo`.